**`settings-hipaa.json`**

`settings-hipaa.json` is the settings file of the Claude Code HIPAA settings example in the anthropics/claude-code GitHub repository. It is deployed under the name `managed-settings.json`. With it in place, commands that run in Claude Code's sandbox reach only the hosts the organization lists. As shipped, the retention period for local session data is 30 days. An organization changes this by setting the key `cleanupPeriodDays` to its own retention period before deploying.